**Q: Cached prompt reads on Claude: one flat discount, or does it vary?**

It varies by model. A prompt cache read is priced as a percentage of that model's base input price, and there are three rates:

- 2.5% on Claude Fable 5.2 and Claude Fable 5.1
- 5% on Claude Opus 5.6, Claude Opus 5.5, Claude Sonnet 5.6 and Claude Sonnet 5.5
- 10% on other models

Applying the rates gives concrete numbers. Claude Fable 5.2 has a base input price of $8 per million tokens, so a million cached tokens cost $0.20 to read. Claude Opus 5.6 at $4 also works out to $0.20, and Claude Sonnet 5.6 at $2 comes to $0.10. A cost calculator should look up the rate per model instead of hard-coding a single percentage.